A portfolio manager reading a draft complains that three different ways of valuing the stock give three ranges scattered over several pages, and he cannot see them next to today's share price. The chart that answers him is the valuation "football field" in Anthropic's initiating-coverage report template, from the equity-research plugin of the anthropics/financial-services repository. The template labels its format critical: it must be a horizontal bar chart showing all valuation methods.

Each method gets one bar running from its low end to its high end: DCF analysis, trading comps (labeled NTM) and precedent transactions. Every bar has its own distinct color, a vertical line marks the current stock price, and the overall valuation range appears at the bottom. In the template's illustration the bars span $42 to $58, $45 to $55 and $48 to $60, the current price is $50, and the range is $42 to $60.